**We already stream and cache our Claude API requests. What's left?**

Before moving on, confirm that those two features are doing their job. Look in the code or the logs for evidence: cache reads above zero, for example, show that cached prompt content is being reused. Having the feature in the codebase does not show that it works on your traffic.

After that check, list the other changes that fit your workload. A task gets shorter through fewer calls, a shorter time to first token, fewer output tokens, faster output, or less time outside the model. Asked this question, `/claude-api latency-optimize` checks the existing features, lists the remaining options a line each, and ends with any paid lever that fits, marked as costing more.